Home-renovation projects run for months, so a planning app saves each chat and resends the whole history on every turn. After the app switches to Claude Opus 5.6, brand-new chats succeed while old ones return a 400, although the supplier server was already renamed from `supplier:v1` to `supplier-v1`.

The old name survives in the history. With the MCP connector (a beta Messages API feature for calling tools on remote Model Context Protocol servers), each tool call appears as an `mcp_tool_use` block carrying a `server_name`. Claude Opus 5.6 and Claude Sonnet 5.6 requests have those returned names checked too, not only the ones in `mcp_servers`.

The response's error code is `mcp_server_name_invalid`, and its message spells out the limits a name has to satisfy, so the developer should log it. For renaming a server in a conversation already under way, Anthropic's Claude Opus 5.6 and Claude Sonnet 5.6 migration guides give the steps.